**Q: I've worked with a few CRM integrations and like to see the tool names before connecting one. What does the Clarify plugin give Claude for working with records and data?**

The Clarify plugin's listing in the Claude marketplace names six tools for records and data: get-records, create-records, update-records, merge-records, query-data and add-comment. Two more tools appear at the top of the list, get-current-user and get-schema. These eight are the first entries in the listing's tool list, which continues with tools for leads, lists, campaigns, custom objects, fields and agents. In describing the plugin, the listing says that users can retrieve, create and update records and query deals, companies, people and meetings through conversation.